The `cold-start-interview` skill in the ip-legal (IP Counsel) plugin, part of Anthropic's claude-for-legal repository, instructs Claude to ask about the user's practice setting a single time, early in Part 0 of the interview. Five answers are offered: solo / small firm (no hierarchy), midsize / large firm, in-house, government / legal aid / clinic, and "My practice doesn't fit any of these." The question comes early because the approval matrix built in Part 4 depends on the answer and needs it to branch correctly.